**Q: I don't want my hook to refuse a risky command outright. Can it make Claude Code check with me first?**

Yes. A `PreToolUse` hook, which runs before a tool call executes, can escalate the call to you by returning `"ask"` as its `permissionDecision`. Claude Code then shows you the normal permission prompt. Print the JSON to stdout and exit 0:

```json
{
  "hookSpecificOutput": {
    "hookEventName": "PreToolUse",
    "permissionDecision": "ask"
  }
}
```

This differs from `"deny"`, which cancels the tool call, and from `"allow"`, which skips the interactive prompt subject to exceptions such as deny and ask rules. Exit codes alone can't request a prompt, because they only block or stay silent.